**Can I choose my own ID for a Claude user profile, say our account number, and register it again at each login?**

**Answer:** Neither part works that way. Anthropic assigns the ID when you create the profile on Claude Platform. It begins with `uprof_`, it is opaque, and it carries none of the details you supplied about the end customer, the person or company using Claude through your product.

Creation happens once per end customer, not at each login. After that you reuse the same ID, sending it on every Claude API request you make for that customer so Anthropic attributes those requests to them. An identifier of your own is a detail you can optionally include, and `external_user_details` has a `reference_id` field, but it is separate from the `uprof_` ID.